**Claude Opus 5.6 comments that a refusal looks wrong**

*When a request gets refused, our app adds a message telling Claude Opus 5.6 what happened and carries on with the conversation. Sometimes the model then tells the user that the refusal seems like a mistake, which is awkward for us. Can we stop that?*

You can make it less frequent. This behavior is known: when an application informs Claude Opus 5.6 of a refusal, meaning a response in which a safety classifier declined the request with `stop_reason: "refusal"`, and then continues, the model might remark that the refusal looks mistaken.

The lever is how your app describes the refusal to the model. Anthropic provides suggested wording for that description, and using it reduces these remarks. Treat it as a reduction and not a guarantee that they disappear.